**An API error hit before Claude replied at all. My message is still queued in the thread helper, right?**

It isn't. When a call to the SDK helper for message threads (a beta Claude Messages API feature, header `message-threads-2026-08-12`) fails before a response starts, an API error being one example, the helper drops the messages you gave to that call. To retry, pass those same messages again, so keep your own copy until the call gets going.

This differs from a stream that ends partway through a response. There, the helper keeps the finished blocks and text that arrived, and an empty `send()` (Go and C#: `Send()`; Ruby: `send_message()`) resends the interrupted turn.